The AI School by MakeBox plugin in the Claude marketplace includes four differently named components: lesson-navigator, mentor-requests, project-starter and school-mentor. Its listing also shows a second, separate entry that repeats the name school-mentor. That second entry is described as a "Patient AI-school mentor for AI School by MakeBox" and is meant for learners who want a guided session. The name school-mentor therefore appears twice among the plugin's contents.